A fourth-year lawyer at a litigation firm is working one commercial case under a partner. Reserve accounting and retainer terms are not part of her job; what she needs captured is the story of the case and how the firm writes.

The cold-start-interview skill in the litigation-legal plugin (GitHub repository anthropics/claude-for-legal) handles this through the `firm-associate` role. For that role it tells Claude to write a firm-world practice profile covering case theory, the pivot fact (the fact the case turns on), partner review, and the seed brief, a prior brief in house style from which Claude learns citation format, structure and tone.

The profile leaves out the in-house reserve, board-memo and ASC 450 sections, and it also leaves out the solo fee and retainer sections.